An application sized for 400,000 tokens of history fits on a Claude model with a 1M-token context window but not on one with 200k tokens. Most Claude models are in the first group, yet the figure is set per model and should not be assumed. To check a specific model before switching to it, look it up in the "All models" table of the Claude Platform documentation, where its output limit is listed as well.